Fifteen columns and 20 rows map trial procedures against visits. The first column names the procedures. Screening follows, spanning Day -28 to -1, then Baseline/V1 on Day 1, then the treatment visits V2 through N with their timing and ± windows, and finally the follow-up visits with ± windows. This table is the Schedule of Activities, or SoA, that Anthropic's clinical-trial-protocol skill in the anthropics/healthcare GitHub repository has Claude build as Section 1.3.